**Questions and answers: backgrounds and speakers in a Zoom Layers scene**

The answers below come from the Layers API reference in the Zoom plugin (anthropics/knowledge-work-plugins), which covers custom video layouts built with the Zoom Apps SDK.

*How does the two-person podcast example make its background?*
It fills a 1280×720 canvas with a gradient and sends the `getImageData()` result to `zoomSdk.drawImage` at zIndex 0:

```javascript
const gradient = ctx.createLinearGradient(0, 0, 1280, 720);
gradient.addColorStop(0, '#1a1a2e');
gradient.addColorStop(1, '#16213e');
ctx.fillStyle = gradient;
ctx.fillRect(0, 0, 1280, 720);
const imageData = ctx.getImageData(0, 0, 1280, 720);

await zoomSdk.drawImage({ imageData, x: 0, y: 0, zIndex: 0 });
```

Here `ctx` is the canvas's 2D context.

*How are the speakers placed?*
Two `zoomSdk.drawParticipant` calls put them side by side, the host at `x: 40` and the guest at `x: 660`. Each call passes a `participantUUID`, `y: 100`, `width: 580`, `height: 500`, `zIndex: 1` and `cutout: 'person'`, which removes the speaker's background.

*Where would an interactive overlay go?*
It belongs at zIndex 2 or higher, above the participant videos, because larger values render on top.

*Which performance tips does this pattern follow?*
The background is one ImageData, matching the advice to pre-render complex backgrounds to a single canvas ImageData and to minimize and batch draw calls. The zIndex values also stay inside the recommended 0–10 range.

*What other tips apply as the scene grows?*
The reference advises `requestAnimationFrame` for animations, clearing unused elements to free resources, and testing on lower-end hardware. For full-screen images it advises tiling the screen, owing to the HiDPI limitation.